A backend developer named Tomasz wants Claude to check his assistant's replies against written criteria, and he is unsure how to lay out the reply and the criteria in one message. The Claude Cookbook recipe "Building evals" (March 3, 2024) gives a Python template for this, called a grader prompt. It announces both inputs, wraps each in its own tag, and returns one user message:

```python
def build_grader_prompt(answer, rubric):
    user_content = f"""You will be provided an answer that an assistant gave to a question, and a rubric that instructs you on what makes the answer correct or incorrect.
Here is the answer that the assistant gave to the question.
<answer>{answer}</answer>
Here is the rubric on what makes the answer correct or incorrect.
<rubric>{rubric}</rubric>
..."""
    messages = [{"role": "user", "content": user_content}]
    return messages
```

The dots stand for the template's closing instructions, which set the standard for correctness and the output format. Tomasz passes his reply as `answer` and his criteria as `rubric`.